# Worked example: a security scan in Python, started two ways

Suppose a project has a skill for the Claude Agent SDK at `.claude/skills/security-check/SKILL.md`. A skill is a directory holding a `SKILL.md` file, which opens with YAML frontmatter fenced by `---` lines. Here the frontmatter reads `name: security-check` and `description: Run a security vulnerability scan`. The Markdown beneath it asks Claude to analyze the codebase for SQL injection risks, XSS vulnerabilities, exposed credentials and insecure configurations.

The first run names the skill outright, using the Python package `claude_agent_sdk`:

```python
import asyncio
from claude_agent_sdk import query, ClaudeAgentOptions, ResultMessage


async def main():
    async for message in query(
        prompt="/security-check", options=ClaudeAgentOptions(max_turns=10)
    ):
        if isinstance(message, ResultMessage) and message.subtype == "success":
            print(message.result)


asyncio.run(main())
```

Only the final `ResultMessage` is printed, and only when its subtype is `success`.

The second run describes the job in ordinary words and prints the whole stream. A scan has to look through files, so the options pre-approve three tools and Claude can inspect the project without pausing to ask:

```python
import asyncio

from claude_agent_sdk import query, ClaudeAgentOptions

options = ClaudeAgentOptions(
    setting_sources=["user", "project"],
    skills="all",
    allowed_tools=["Read", "Grep", "Glob"],
)


async def main():
    async for message in query(prompt="Check this project for security issues", options=options):
        print(message)


asyncio.run(main())
```

In the printed messages, the invocation of the skill appears as a use of the Skill tool. The tool calls made while the skill runs come after it, which for this scan are Read calls on the project's files.

A TypeScript version passes the same values under camel-case names: `settingSources: ["user", "project"]`, `skills: "all"` and `allowedTools: ["Read", "Grep", "Glob"]`.